**File reads in Claude Code have a token limit. Fixed, or adjustable?**

Adjustable, through an environment variable. Claude Code 2.1.0 (January 7, 2026) added one that overrides the default file read token limit:

```
CLAUDE_CODE_FILE_READ_MAX_OUTPUT_TOKENS
```

As the name indicates, the limit is counted in tokens. Set the variable in the environment where Claude Code runs when the default doesn't suit the files you work with. It addresses file reads specifically. Large command output was handled by a different change: Claude Code 2.1.2 (January 9, 2026) began saving large bash command outputs to disk instead of truncating them.